Claude Motion is a Claude feature, in beta on Team and Enterprise plans, that turns a user's own content into short animations. Typical outputs include an explainer to play at an all-hands meeting, an animated chart for a board deck, and a product walkthrough for onboarding customers. The person supplies the material and describes what they want, and Claude produces an animation that plays like a brief video.